**The geothermal energy example of a direct prompt**

The geothermal energy example from Claude Academy's "Claude with Amazon Bedrock" course demonstrates directness, meaning the use of instructions and action verbs in a prompt to Claude. The weaker prompt is a question: "I was reading about renewable energy and geothermal energy sounds neat. What countries use it?" The stronger prompt is an instruction: "Identify three countries that use geothermal energy. Include generation stats for each."